**Q: First time setting up Claude Models on Google Cloud (Anthropic managed). What host will my app actually talk to?**

Your API requests go to `claude.googleapis.com`. That host is Google Cloud's gateway, and it forwards each request on to Anthropic. Your application therefore connects to Google Cloud's endpoint, not to Anthropic's inbound IP addresses (`160.79.104.0/23`, `153.61.224.0/22` and `2607:6bc0::/48`), which networks use to reach the Claude API, Claude Console and claude.ai. Those ranges don't apply to API requests on Claude Models on Google Cloud (Anthropic managed), so allowing them in an egress firewall doesn't open the path to the gateway.